A relative path given to Claude Code's `marketplace add` command is interpreted from whatever directory you are currently in. If you run the command somewhere other than where the path begins, Claude Code may find nothing there and cannot add the plugin catalog. Two remedies work: switch to the starting directory and run the add again, or replace the relative path with the absolute location of the marketplace folder. The failure is reported as `Path does not exist: <path>`, and the resolved path inside that message shows where Claude Code looked.